An operations lead at a medical billing company likes how the `icd10-cm` skill pulls billable diagnosis codes out of a clinical note. His question is whether that work could be started by the company's own automated pipeline, without a person typing at a terminal.

Anthropic's anthropics/healthcare repository (Claude for Healthcare) has a directory reserved for that arrangement. The `managed-agents/` folder is meant for `agent.yaml` templates aimed at the Managed Agents API (`/v1/agents`). These templates are intended to carry the same skills as the repository's plugins. The difference lies in where they run: behind a customer's workflow engine, where the plugins run in an interactive Claude Code session.

He should treat this as a plan for now. The folder is a placeholder, and its README says "Nothing here yet."